Logins, admin actions and configuration changes across both Claude Enterprise and the Claude Platform can be retrieved programmatically. Anthropic's name for this category of data is activity events, and the Claude Compliance API is the interface that provides them. Alongside activity events, that API also gives access to a second kind of data, conversation content from Claude Enterprise.